Sellers who want to stay inside Microsoft Office 365 can get three deliverables there from Claude: RFP responses whose changes are tracked, models for quota and comp built on real formulas, and templated proposal decks whose charts can be edited. Anthropic says context follows the user between the apps and their Outlook threads. The product that does this is Claude for Microsoft 365.